**Telling whether a fallback model answered**

Confirming that a second model answered a Claude Messages API request under the server-side fallback beta takes two checks, since running and answering are different things. One check is that `stop_reason` isn't `refusal`. The other is that `usage.iterations` includes an entry like the shortened one below, whose type is `fallback_message`. When both hold, `response.model` in the Python SDK gives the answering model's ID, written here as the placeholder `FALLBACK_MODEL_ID`.

```json
{
  "type": "fallback_message",
  "model": "FALLBACK_MODEL_ID",
  "input_tokens": 412,
  "output_tokens": 264
}
```